MCP connector and client-side MCP helpers are separated by one question: who runs the MCP client? The MCP connector links Claude to remote MCP servers so that it can call their tools, and you run no client of your own. The client-side MCP helpers are SDK helpers for when you do run one, for example for local servers, prompts or resources. They convert between MCP types and Claude API types.